# Why Priority Tier Tokens Are Weighted on the Claude API

Raw token counts and Priority Tier consumption are different quantities. Priority Tier is a legacy service tier for organizations with an existing capacity commitment, and Anthropic deducts from that capacity using burndown rates: multipliers applied to each kind of token.

**Prompt caching.** An ordinary input token deducts 1 token. A token written to the cache deducts more, and the amount depends on the TTL, the lifetime of the cache entry: 1.25 for a 5-minute TTL and 2.00 for a 1-hour TTL. A token read back from the cache deducts only 0.1. Writing 800 tokens therefore uses 1,000 or 1,600 tokens of input capacity, while reading those 800 tokens uses 80.

**US-only inference.** A request with `inference_geo: "us"` on a Claude 4.6 or later model, such as Claude Opus 4.7, deducts 1.1 tokens per input token and 1.1 per output token. Burndown reflects relative pricing, and US-only inference is priced at 1.1x on those models. With that setting, 800 uncached input tokens use 880 tokens of capacity.

**Seeing the balance.** For `service_tier="auto"` requests to a model with a commitment, the Messages API reports capacity in six headers:

```text
anthropic-priority-input-tokens-limit: 10000
anthropic-priority-input-tokens-remaining: 9618
anthropic-priority-input-tokens-reset: 2025-01-12T23:11:59Z
anthropic-priority-output-tokens-limit: 10000
anthropic-priority-output-tokens-remaining: 6000
anthropic-priority-output-tokens-reset: 2025-01-12T23:12:21Z
```

Input and output each get a limit, a remaining amount and a reset. The first two are numbers and the reset is a timestamp. When estimating whether upcoming traffic fits within a remaining amount, apply the multipliers to the expected tokens first.